Changes to the translation rules of a Claude Code migration go through a person: amendments wait in a queue for the human and are applied between batches. Inside any agent loop the rules stay fixed, so the implementers, reviewers and fixers at work can read them but cannot rewrite them. This read-only policy is stated at the top of the RULEBOOK.md template in Anthropic's Claude Code Migration Kit.